**Q: I'm rebuilding the edit history of one agent proxy rule. How do I put the updates in order, and what is `path_pattern_count: 0` telling me?**

Order them by `version`. In the Claude Compliance API (`GET /v1/compliance/activities`), each `ccr_agent_proxy_rule_updated` activity includes `version`, the rule's version after the update, and that number increases by one on every update. Group the activities by `rule_id` and sort on it.

`path_pattern_count` gives how many request path patterns, either prefixes or regular expressions, narrow the requests the rule matches after the update. A value of 0 means the rule matches every path.

```json
{
  "type": "ccr_agent_proxy_rule_updated",
  "rule_id": "apr_01HX...",
  "version": 3,
  "path_pattern_count": 0
}
```

This example rule has no path restriction at version 3.